Priya runs the network for a logistics company whose new Model Context Protocol (MCP) server sits behind HAProxy. To send different tool calls to different backends, she wrote a script that opens every JSON body. She would like to retire it without replacing her equipment.

SEP-2243, the MCP proposal for header standardization on the Streamable HTTP transport (created 2026-02-04, status Final), mirrors the request's `method` into `Mcp-Method` and the tool, prompt or resource identifier into `Mcp-Name`. HAProxy can route on those headers. The proposal cited header-based support in all major load balancers (HAProxy, NGINX, Cloudflare, F5, Envoy/Istio) and in 9 of 11 popular rate-limiting solutions, and it noted that most observability solutions can extract data from HTTP headers. Since the rate-limiting support is not universal, Priya should check her own product. The current MCP specification holds the authoritative requirements.